Before reading her short story aloud to a writing group, Chloe wants the margin notes out of sight so that she sees only the prose. Claude Docs can hide or show comments with Option+Shift+C on a Mac or Alt+Shift+C on Windows. The shortcut has a focus condition: it works with focus on one of the doc's own controls. A simple way to get there is to press Escape, which leaves the text, and then press the shortcut. After the reading, she uses the same keys under the same condition to show the comments again and work through the group's earlier feedback.